An analyst's dashboard turns typed questions into charts through the Claude API, and its developer must decide which settings to test for speed. His first list holds only models smaller than the one in use.

A measured latency search lays out a wider grid of configurations, multiplying three things:

- every current-generation Claude model the account can call, larger than today's as well as smaller;
- every effort level that the model accepts;
- the thinking settings that it accepts: on, off, or up-front thinking off.

He looks up the current lineup and each model's accepted settings before building the grid. Older models enter only if the project runs one now or someone asks for them. Every other speed lever stays at its baseline setting, meaning its value in the current setup, during this sweep.